**A four-tier risk model for agent autonomy: Twilio's Feature Factory**

Michael Carpenter, Director of Product on Twilio's Programmable Voice team, used Claude Code to build the Feature Factory, a system that takes a brainstormed idea through a pipeline of subagents to produce specs, tests, code and documentation. Before writing business logic, he decided what the AI could do on its own and sorted operations into four tiers.

Tier one is fully autonomous and covers read-only queries such as logs and status checks. Tier two is controlled with guardrails; his example is sending a rate-limited test SMS. Tier three requires human approval and covers deploying code, configuring webhooks and purchasing numbers. Tier four is never autonomous: deleting resources, force-pushing and skipping hooks.

By Carpenter's account, every tool, operation and decision in the next 90 days was filtered through this model. It was tested later by chaos validation, which checked whether the system would recommend operations that trigger billable API activity. The tier model caught it. Carpenter attributed this to the architecture encoding the principle that operations with financial consequences require human approval, and not to anyone having thought to test for that case specifically. "Trust is architectural, not accidental," he said.

The same caution shaped his view of pacing. He warned of the temptation to jump from "this works interactively" to "let it run autonomously," arguing that each intermediate stage teaches something about how the system fails and that this knowledge makes the next stage safe. His advice for someone starting a first serious Claude Code project is to "graduate trust with evidence, not hope," which means starting supervised and increasing autonomy one step at a time.